A general counsel learned of a rule's effective date only a week before it arrived, and he asks his compliance manager for a routine that catches such things earlier. Anthropic's Legal Productivity Plugin describes a five-step regulatory monitoring approach in its compliance-check skill. Subscribe to regulatory authority communications, such as newsletters, RSS feeds and official announcements. Track relevant legal publications for analysis of new developments. Review industry association updates for sector-specific guidance. Maintain a regulatory calendar of known upcoming deadlines, effective dates and compliance milestones. Brief the legal team on material developments that affect the organization's processing activities. The first three steps bring information in, the calendar records dates like the one that nearly slipped past, and the briefing passes material items to the lawyers.